**Slightly paranoid maintainer here: can a random outside contributor grab our MCP Registry token just by opening a PR from a fork?**

Not by default. On GitHub, pull requests from forks get no secrets, and their authors can't push branches to your repository, so external contributors have no path to the token your Actions workflow uses for the MCP Registry (in preview). That changes if you make one of two configuration mistakes. One is publishing from a `pull_request_target` workflow that checks out PR-head code, which exposes your secrets to fork code. The other is running the publish job on self-hosted runners in a public repository, where fork PRs may schedule jobs. People with write access are a separate matter: they can reach a plain repository secret through branch or tag pushes.